Access Transparency events become traceable when the customer logs the `id` from each Claude Messages API response in its own systems. Store that `msg_...` value alongside internal metadata, such as the application, end user, or conversation that produced the request. When an `anthropic_access` event arrives to report a human view by Anthropic personnel, join its `resource_details.id` against those logs to identify exactly which request was viewed.